The frontmatter of a skill built in Anthropic's Small Business plugin is the YAML block in `SKILL.md`, and the plugin's skill authoring reference (`skill_authoring.md`) gives its template:

```yaml
---
name: <matches the folder exactly — lowercase, hyphens, no underscores>
description: >
  <What it does, then when to trigger it. Third person. One paragraph.>
allowed-tools: Read, WebFetch
---
```

Only seven fields are listed as safe: `name`, `description`, `allowed-tools`, `license`, `metadata`, `compatibility` and `version`. Any other field risks the parser rejecting the skill.